**Is there a Claude plugin that will show my ad results and my site traffic together?**

Yes. Hermoso Ads Reporting, made by Hermoso AI and listed in the Claude marketplace, brings ad reports and website analytics into a single answer. The point of combining them is that you can see which campaigns to scale, which to pause and which need fixing. Two conditions apply. The plugin is read-only, so it reports on your accounts without changing anything in them, and it requires a Hermoso account, which is free to start.